Searching the options of the `ant` command-line worker, a developer at a moving company looks for somewhere to plug in his truck-availability function. His setup starts a fresh sandbox for every customer conversation, and he wants the agent to call that function.

He won't find such an option. In a Claude Managed Agents (beta) self-hosted sandbox, the function would be a custom tool, meaning a tool that your own code runs, and the `ant` CLI worker has no way to register a custom tool implementation. Among the prebuilt workers, serving custom tools takes the SDK worker: `EnvironmentWorker`, found in the Python, TypeScript and Go SDKs.

His one-sandbox-per-conversation layout is the sandbox-per-session pattern. In that pattern, the SDK worker runs inside the sandbox.